The output of a Bash command that Claude runs with a current code execution tool version (`code_execution_20250825` or later) comes back from the Claude API with the type `bash_code_execution_result`. File operations report under types matching the pattern `text_editor_code_execution_*_result`. The legacy `code_execution_20250522` tool instead returned `code_execution_result`. A Bash result has this shape:

```json
{"type": "bash_code_execution_result", "stdout": "   A  B  C\n0  1  2  3\n1  4  5  6", "stderr": "", "return_code": 0, "content": []}
```